Your sign-in to a service and your working connection both survive when the service's provider moves its MCP server to a new URL. Claude keeps each connector on the endpoint it had at installation time. If you added a connector from the Claude Connectors Directory while it pointed at `https://mcp.example.com/sse`, it goes on using that address even after the listing moves to `https://mcp.example.com/mcp`. This is how previously added connectors behave through a provider's endpoint change.